**All our Claude traffic stopped at once, even for linked customers with plenty of credit. What would do that?**

Check whether the error is `enforced_spend_limit_reached`. It means your organization hit the monthly spend cap of its usage tier, and at that point the Claude API refuses every request from your organization. Requests billed to customers through Linked billing (beta) are refused along with the rest, however well funded those customers are, because they still run in your organization. The customers' traffic didn't get you there, though: usage that you bill to a customer doesn't count toward that cap, so look at the usage that wasn't customer-billed.